**Q: I'm exporting a remote session through the Compliance API and some content blocks have `type: "control"`. Is that where the tool's arguments and output are stored?**

No. In the Compliance API's "Retrieve remote session messages" endpoint (GET `/v1/compliance/apps/sessions/remote/{claude_remote_session_id}/messages`), a block with `type: "control"` records a control event. Examples are a permission request for a tool call, an answer to such a request, or a request about a tool call on the user's own computer. The block carries identifiers and decisions only, and it never holds the tool's input or output. The arguments appear in the `input` field of a `tool_use` block, and the text that the tool returned appears in the `content` of a `tool_result` block. Either of those can be shortened or withheld, which `truncated: true` signals.